**Q: I'm pretty new to Zoom development and want a service that reacts to webhooks and then calls Zoom's API using Rivet. What order should I build things in?**

The Zoom plugin for Claude has a guide for this, the "Rivet Event-Driven API Orchestrator", and it lays out five high-level steps for the Node.js backend:

1. Instantiate one or more Rivet module clients.
2. Register your webhook event handlers.
3. Start the receiver (or receivers) and expose the `/zoom/events` endpoint (or endpoints).
4. From inside the event handlers, call the typed endpoint wrappers.
5. Persist state and tokens, and return results that the user can see.

Handlers are registered before the receivers start, and the API calls are made from those handlers. The flow allows for more than one client, receiver and `/zoom/events` endpoint.